**Q: `<base directory>/shared/evals/report` is where the claude-api skill's eval report builders live. That means my repo root, right? There's no `shared` folder in it.**

The placeholder refers to the skill's location rather than your project's. When the claude-api skill loads, it displays a value labelled "Base directory for this skill". Put that value in place of `<base directory>`:

```bash
R="<base directory>/shared/evals/report"
B="$R/build-report.mjs"; [ -f "$B" ] || B="$R/build-report-lite.mjs"
node "$B" .claude/hillclimb/<flow>/
```

Two separate locations appear in this command. The builder scripts come from the skill's base directory, while `.claude/hillclimb/<flow>/` is the flow directory holding your eval's results. The lite builder ships with the skill, which is why it is missing from your repository unless someone copied it in.